A moving company runs two Claude tools against the same hosted truck-scheduling server: a quick quote chat built on the Messages API and a longer dispatch planner built on Managed Agents. The developer maintaining both wants to know where the server's credential belongs in each one.

The location differs by product. With the MCP connector, the beta Messages API feature for reaching remote Model Context Protocol (MCP) servers, every request carries an `mcp_servers` array. The server's OAuth token, if it needs one, sits in that entry's optional `authorization_token` field, and a matching `mcp_toolset` goes in `tools`.

Managed Agents separates the two concerns. The MCP server is declared once on the agent, and each session supplies credentials by referencing a vault. The dispatch planner's agent definition therefore contains no secret, while the quote chat sends its token along with each call.